**Q: I'm embedding a Zoom meeting with the web Meeting SDK's Component View. I figured media fixes and cleanup on page unload happen by default, so I only pass a container to `init`. Is that so?**

Passing only the container is valid, but those two behaviors are off by default. In Component View, the embeddable integration of the Zoom Meeting SDK for Web, `await client.init()` requires just `zoomAppRoot`, the container HTMLElement. According to the zoom-meeting-sdk-web skill in the partner-built Zoom plugin, `patchJsMedia` (auto-apply media fixes), `leaveOnPageUnload` (clean up on page unload) and `debug` (debug logging) all default to false, so you turn them on yourself:

```javascript
await client.init({
  zoomAppRoot: document.getElementById('meetingSDKElement'),
  language: 'en-US',
  patchJsMedia: true,
  leaveOnPageUnload: true,
});
```

Other optional settings are `language`, `enableHD` for 720p and `enableFullHD` for 1080p.